**Interview questions on combining a YAML body with `ant` flags**

These questions concern Anthropic's `ant` CLI and this template for a beta Managed Agents agent:

```sh
ant beta:agents create <<'YAML'
name: Research Agent
model: claude-opus-5-6
system: |
  You are a research assistant. Cite sources for every claim.
tools:
  - type: agent_toolset_20260401
    default_config: {permission_policy: {type: auto}}
    configs:
      - {name: web_fetch, enabled: true}
      - {name: web_search, enabled: true}
YAML
```

**Why is `YAML` in quotes on the first line?** A quoted heredoc delimiter switches off shell expansion, so the body, including the multi-line `system: |` prompt, reaches `ant` as typed.

**What do `default_config` and `configs` do?** The first gives the toolset its default permission policy, here `type: auto`. The second holds settings for individual tools. `web_fetch` and `web_search` are enabled because a research agent needs the web; for any other agent, both are set to false.

**Someone adds `--name "Market Scout"`. Which name is used?** `Market Scout`. Body and flags are merged, and a flag beats a top-level scalar or array field of the same name.

**Someone adds one `--tool` flag for a custom tool. How many tool entries are sent?** One. Repeated `--tool` flags accumulate among themselves, one element each, as `--event` and `--message` do, but they overwrite the body's array completely. The `agent_toolset_20260401` entry disappears.

**Can `--model '{id: claude-sonnet-5-6}'` override the template's model?** Not dependably. `model` on `beta:agents create` is an object, and for objects the winner can vary with the `ant` version. It belongs in the body or in flags, never in both.